**I bumped `version` to 2.0.0 in marketplace.json, but the plugin's own `plugin.json` still says 1.0.0. The marketplace overrides it, right?**

It goes the other way for a relative-path entry, meaning one whose `source` is a path like `./plugins/lint` inside the marketplace. When Claude Code installs such a plugin and the two versions disagree, the value in the plugin's manifest, `plugin.json`, takes precedence. In your case that is 1.0.0.

`claude plugin validate` points out the mismatch on `plugins[i].version` as a Warning, not an Error: `Entry declares version "x" but <path>/plugin.json says "y". At install time, plugin.json wins`. Update `plugin.json` to 2.0.0 so that both files match.